**Add a routing rule**, a tenant-level check on the Claude for Government Readiness page, stays unfinished until at least one routing rule points at an active organization. In the meantime, people who don't yet have an account are turned away. The tenant administrator clears it under **Routing rules** in the tenant admin portal. If the tenant has no active organization, the administrator first creates one on the **Organizations** page.